**Q: Claude already shows its own "How do you want to sign in?" dialog box when someone adds my connector. So I can leave my login page untouched, right?**

No. If your MCP connector offers signing in with Claude (a beta feature for remote connectors with a Verified directory listing), your authorization server's login page must include a Claude button. Place it beside the other login options that the page already offers.

The dialog box in Claude doesn't replace this button. Timing matters too: while your OAuth app is in testing, show the login page's button only to your test users. Show it to everyone when you submit the sign-in option to Anthropic for review.